**Customer's cloud team likes to clean up old buckets. Should I warn them off this one?**

They host their Enterprise Frontier Safeguards (EFS) bucket. I assumed that if they wanted it gone, I'd just remove the storage destination on our end first.

Warn them, because that removal isn't available to you. As soon as a workspace has used the customer's bucket, your platform can't delete its storage destination. The customer should therefore plan to keep three things: the bucket itself, their key if they hold one, and Anthropic's access to both. Ask their cloud team to leave the bucket and any key out of cleanup, and to leave Anthropic's access in place.